Tomasz builds a video-processing agent that needs a system tool, a Python library and a Node.js module. He has been maintaining a shell script of install commands for three different package managers.

A `cloud` environment in the beta Claude API lets him declare them in `config.packages`. It holds arrays of strings under six keys: `apt` for Ubuntu/Debian, `cargo` for Rust, `gem` for Ruby, `go` for Go, `npm` for Node.js and `pip` for Python. Its own `type` defaults to `"packages"` and can be skipped. With `limited` networking, `networking.allow_package_managers` has to be `true` for `packages` to be used.

```json
{
  "name": "video-agent",
  "config": {
    "type": "cloud",
    "networking": {"type": "limited", "allow_package_managers": true},
    "packages": {
      "apt": ["ffmpeg"],
      "pip": ["numpy"],
      "npm": ["typescript"]
    }
  }
}
```

This body goes to `POST /v1/environments`.